A follow-up request that misses the cache right after a `max_tokens: 0` pre-warm call may point to a misplaced marker. If the throwaway user message carried the marker, the Claude prompt cache entry is tied to that text, which the real request does not contain. The fix is to find the final block both requests have in common, usually the system prompt or tool definitions, and put `cache_control` there.